**Does MCP's conformance rule add extra mandatory security tests, say for auth or input validation?**

It adds no separate security mandate. SEP-2484 (created 2026-03-27), which requires conformance tests before in-scope Model Context Protocol Standards Track SEPs reach `Final`, states that it has no direct security implications. It asks for no security-specific coverage beyond what the MUST requirements of the underlying SEP call for.

So if a SEP's normative text includes a security-relevant MUST, that requirement gets a row in the traceability file like any other, as a check or a documented exclusion. SEP-2484 does note a benefit: conformance tests that exercise auth flows, input validation or transport security improve the ecosystem's security posture by catching regressions.